Workflow design for a Claude application rests on one key idea: take a big task and break it down into much smaller, more specific subtasks. A workflow is a predefined series of calls to Claude that solves a known problem, and the breakdown is what allows Claude to deal with one narrow subtask at a time instead of the whole job.